Thirty captures of a desktop come to about 30,000 to 54,000 input tokens, given roughly 1,000–1,800 tokens apiece. Tokens are one concern, and the Claude API's limits on image count and request size are another. An agent can cut its tokens with tool result clearing while its thinking stays valid, yet the cleared images continue to count against those limits. The history therefore must be made shorter before the limits are hit, which is the job of screenshot history management in a long computer use loop.